Each month, a finance analyst named Oluwaseun splits the company's Claude Code usage among departments. He keeps a lookup sheet that maps people to teams, and it goes stale whenever someone moves.

Claude Code can carry those labels in the telemetry itself. Custom keys set in the `OTEL_RESOURCE_ATTRIBUTES` environment variable, such as `department` or `team.id`, appear as attributes on Claude Code's OpenTelemetry metrics and events. Once each team's configuration sets those keys, Oluwaseun groups by `department` directly in the monitoring backend.

The variable `OTEL_METRICS_INCLUDE_RESOURCE_ATTRIBUTES` controls whether the custom keys are included, and it defaults to true, so nothing else needs switching on. One exception affects key names: in sessions signed in to a Claude apps gateway through `/login`, `user.*` and `identity.*` keys set this way are ignored.